**I set my federation rule's token lifetime to an hour, but the tokens expire after about ten minutes. Why?**

The configured value is not the only limit. In the Claude API's beta Update Federation Rule endpoint, `token_lifetime_seconds` replaces the lifetime of access tokens minted via the rule and accepts 60 to 86400 seconds. Minted tokens are capped at `max(60, min(this value, 2 × remaining assertion validity))` seconds, so the time left on the assertion being exchanged also counts.

With `token_lifetime_seconds` at 3600 and an assertion that has 300 seconds of validity left, the cap is min(3600, 600), or 600 seconds, which matches your ten minutes. With 20 seconds left, the inner value is 40 and the cap becomes 60 seconds.